Existing agent users need a new role assigned when an MCP server's scope list grows in a Keycloak realm that already serves a self-hosted Claude Managed Agents deployment. The administrator gives the new scope's role to the users of the agents meant to have that scope. This step is skipped during first-time setup. After the assignment, the administrator must run the role removal test.